Priya builds a small TypeScript script with the Claude Agent SDK to tidy up her team's repository. She is used to the Claude Code CLI picking up her personal preferences and the repository's configuration, and she is about to write a helper that reads those files and feeds them to the script by hand.

The helper is unnecessary. The SDK's `query()` function has an option called `settingSources`, which controls which filesystem settings get loaded. When she leaves it out, the SDK loads user, project, and local filesystem settings, the same behavior as the CLI.

```typescript
import { query } from "@anthropic-ai/claude-agent-sdk";

// No settingSources: user, project, and local settings are loaded
const result = query({ prompt: "Tidy up the README" });
```

Priya deletes the draft helper and keeps the call as written.